**Pasting the wrong Claude Code install command on Windows**

PowerShell and CMD each need their own command to install Claude Code natively. CMD takes this one:

```batch
curl -fsSL https://claude.ai/install.cmd -o install.cmd && install.cmd && del install.cmd
```

PowerShell takes this one:

```powershell
irm https://claude.ai/install.ps1 | iex
```

Swapping them fails, and the fix is to run the command for the shell that is open. A CMD window given the PowerShell line reports `'irm' is not recognized as an internal or external command`. A PowerShell window given the CMD line reports `The token '&&' is not a valid statement separator`.